**Our team builds on Amazon Bedrock. Do we have to switch to the Claude API to try Claude Managed Agents, and which beta header applies?**

You don't have to switch. Amazon Bedrock is one of four platforms that offer Claude Managed Agents, and the feature is in beta on every one of them:

- Claude API (beta)
- Amazon Bedrock (beta)
- Claude Platform on AWS (beta)
- Claude Models on Google Cloud (Anthropic managed) (beta)

Amazon Bedrock and Claude Platform on AWS are listed as separate platforms, and both are supported. Moving to the Claude API would not take you out of beta, because Managed Agents has beta status there too. The beta header for Claude Managed Agents is:

```
managed-agents-2026-04-01
```